**Troubleshooting: streamed Claude output appears late or stops mid-sentence (Python)**

Two display problems come up when printing a Claude API stream with the Python SDK, and they have separate causes.

**Text does not show as it is generated.** Check the `print` call. Streamed text should be written as `print(text, end="", flush=True)`, since `flush=True` is what puts each token on screen right away.

**The reply ends partway through.** The stream may have been interrupted, and what you have is incomplete content. A finished response closes with the `message_stop` event, which fires once at the end, just as `message_start` fires once at the beginning with the message metadata. Track whether `message_stop` arrived, and treat the text as partial if it did not.

```python
completed = False
try:
    with client.messages.stream(
        model="claude-opus-5-6",
        max_tokens=64000,
        messages=[{"role": "user", "content": "Explain tides"}]
    ) as stream:
        for event in stream:
            if event.type == "content_block_delta" and event.delta.type == "text_delta":
                print(event.delta.text, end="", flush=True)
            elif event.type == "message_stop":
                completed = True
except anthropic.APIConnectionError:
    print("\nConnection lost. Please retry.")
except anthropic.RateLimitError:
    print("\nRate limited. Please wait and retry.")
except anthropic.APIStatusError as e:
    print(f"\nAPI error: {e.status_code}")

if not completed:
    print("[response incomplete]")
```

The `try` encloses the whole `with` block, and the three handlers run from connection loss to rate limiting to other API errors. A connection error calls for a retry, a rate limit calls for waiting first, and `e.status_code` identifies any other failure. Also set timeouts that suit your application.